**Where do web search domain and location settings go on Claude Managed Agents?**

*I'm porting from the Messages API, where I put domain lists and the user's location on the `web_search` tool in `tools`. Do those controls exist for Managed Agents?*

They do, and they belong on the `web_search` entry of the agent toolset. Web search is on by default in that toolset. On the entry you can set `allowed_domains` (results only from these domains) or `blocked_domains` (never results from these domains), and it also accepts `user_location` to localize results. Choose one domain list rather than both. One difference to plan for while porting: web search on Claude Managed Agents comes without `max_uses`, `citations` or `cache_control`.